The parallelization workflow makes optimization easier for developers building with Claude. In this pattern, a complex task is split into specialized sub-tasks that run simultaneously, and a final step aggregates their results. Each sub-task has its own prompt, so that prompt can be improved and tested independently of the prompts for the other sub-tasks.